**What the offline Linux package of Claude Desktop on 3P contains**

The offline Linux package of Claude Desktop on third-party (3P) includes Claude Desktop, the Claude CLI binary and the VM workspace bundle. It leaves out the system packages that the app uses. `apt` installs those from the package mirror that the devices already use, so the mirror must have:

- the QEMU and UEFI firmware packages, for tasks
- `bubblewrap` and `socat`, for the sandbox in Code sessions
- `openssh-client`, for SSH remote sessions
- `gnome-keyring`, for saved sign-ins and keys, unless the device has KDE Plasma